An application that parses Claude's replies may need every reply to match a schema. From November 14, 2025, such an application could get that guarantee on the Claude API by calling Claude Sonnet 4.5 or Claude Opus 4.1 and adding the beta header `structured-outputs-2025-11-13`. The feature behind the header was structured outputs, then in beta. On January 29, 2026, it left beta on the Claude API for Claude Sonnet 4.5, Claude Opus 4.5, and Claude Haiku 4.5 with no header required, while staying in beta on Amazon Bedrock and Microsoft Foundry.